November 9, 2026 was the date listed for a session on evals for AI agents in Anthropic's live monthly series for Claude Startups members. The second half of its title refers to getting the most out of each new model. In the Claude Startup Webinars listing, the session appeared as "Evals for AI Agents: How to Get the Most Out of Every New Model".